# Choosing a minimum Anthropic PHP SDK version for Bedrock, Foundry or Vertex

A PHP application that reaches Claude through a cloud platform uses one of the platform clients in the Anthropic PHP SDK (anthropic-sdk-php). These clients and their options arrived over several releases in early 2026, so the lowest workable version depends on the platform and on how the application connects.

**Any of the three platforms.** The Bedrock, Foundry and Vertex clients were all added in version 0.6.0, released on 2026-02-19. That release is the starting point for each of them.

**Bedrock with an API key.** Having the Bedrock client is not enough on its own if the application authenticates with an API key. Support for API key authentication in Bedrock came with 0.9.0 on 2026-04-01. The same release added an error type field to `APIStatusException` and structured `stop_details` on message responses.

**Vertex through the US multi-region endpoint.** Version 0.10.0 (2026-04-07) added support for this endpoint, so an application that uses it needs a newer release than the one that introduced the Vertex client. Support for the claude-mythos-preview model also shipped in 0.10.0.

**Bedrock Mantle.** The Mantle client was created in 0.11.0. It carries the same date as 0.10.0, 2026-04-07, so the version number, and not the date, tells whether an installed SDK has it.

| Need | Added in | Date |
|---|---|---|
| Bedrock, Foundry or Vertex client | 0.6.0 | 2026-02-19 |
| API key authentication for Bedrock | 0.9.0 | 2026-04-01 |
| Vertex US multi-region endpoint | 0.10.0 | 2026-04-07 |
| Bedrock Mantle client | 0.11.0 | 2026-04-07 |

When an application has several of these needs, the highest version among them sets the floor. Mantle together with the Vertex US multi-region endpoint, for example, calls for 0.11.0 or later.